**I run a small shop and heard Anthropic has something for businesses like mine. What is Claude for Small Business, exactly?**

Claude for Small Business is a package with two parts: connectors, which link Claude to other software, and ready-to-run workflows, which are jobs already set up for you to pick. Both are built for the tools that small businesses already depend on, such as Intuit QuickBooks, PayPal, and HubSpot. Anthropic announced its availability in the Claude changelog, in an entry titled "Claude for Small Business is now available," and filed it under the Plugins feature. You turn it on in Claude Cowork and then connect the tools you use.